**Q: Enterprise-managed connectors only apply to Claude chat, correct? Claude Code needs its own setup?**

No, the access is not limited to chat. Enterprise-managed authorization is the Anthropic feature that lets admins provision MCP (Model Context Protocol) connectors through their organization's identity provider. Connector access granted this way stays consistent across three places: Claude chat, Claude Code, and Cowork. An employee who inherits access to a connector through their identity provider groups and roles therefore has consistent access to it in Claude Code and in Cowork as well as in chat.